The "Pipeline and forecast" group in the sales plugin of Anthropic's knowledge-work-plugins GitHub repository holds six skills: `pipeline-review`, `crm-hygiene-check`, `forecast`, `team-pipeline`, `rep-context` and `win-loss-review`. A skill in this plugin runs when a request matches it, or directly by name, as in `/sales:call-summary`. The plugin is designed primarily for Cowork, Anthropic's agentic desktop application, and it also works in Claude Code.